Amara leads a team and reviews many pull requests. To get a summary from Claude, she has been copying the diff, the comment thread and the list of changed files by hand.

A Claude Code skill can pull all three from the GitHub CLI through dynamic context injection, where `` !`<command>` `` placeholders run first and are replaced by their output:

```yaml
---
name: pr-summary
description: Summarize changes in a pull request
context: fork
agent: Explore
allowed-tools: Bash(gh *)
---

## Pull request context
- PR diff: !`gh pr diff`
- PR comments: !`gh pr view --comments`
- Changed files: !`gh pr diff --name-only`

## Your task
Summarize this pull request...
```

The three `gh` commands finish before Claude sees the prompt, so the task instructions arrive alongside live data. `context: fork` runs the skill as a forked subagent, and `allowed-tools: Bash(gh *)` pre-approves the GitHub CLI commands. If one command fails, the whole invocation aborts.